Fatima leads a small platform team at a publishing house. They have concluded that one workflow needs several AI workers, but she would prefer not to build the machinery that coordinates them. Anthropic's article "Building multi-agent systems: When and how to use them" speaks to both halves of her situation. First, it advises reserving multi-agent architectures, where several LLM instances run in separate contexts, for cases where they provide clear benefits that justify the additional cost. Her team should be able to point to one of three constraints: context from one subtask pollutes another, independent subtasks can run in parallel, or specialized tools and prompts would conflict inside one agent. Second, the article notes that managed infrastructure can also handle this, and it points to multiagent orchestration in Claude Managed Agents.